Salesforce in Claude, a plugin built with Salesforce and announced in beta on September 15, 2026, includes CRM updates among the work that its skills cover. By default, Claude asks the seller to approve each change before it is written. Anthropic's changelog entry describes this approval step as the default, and it applies to every change individually.